`claude plugin validate`, run on a Claude Code plugin marketplace directory, checks more than `marketplace.json`. It also examines the `plugin.json` of each relative-path plugin, meaning a plugin stored inside the marketplace directory whose entry has a `source` such as `"./plugins/my-first-plugin"`. Problems found in those `plugin.json` files are reported in this form:

```text
plugins[N] plugin.json → <field>: <message>
```